`contact_center:read:engagement:admin` is the granular OAuth scope for three Zoom Contact Center endpoints: getting an engagement, getting an engagement's events, and getting an engagement's survey. The scopes reference in the Zoom plugin from Anthropic's knowledge-work-plugins repository lists other scopes for related calls. Starting an engagement needs `contact_center:write:engagement:admin`, updating one needs `contact_center:update:engagement:admin`, and listing engagements needs `contact_center:read:list_engagements:admin`.